A hotel concierge chatbot on Claude Sonnet 5.6 works all evening, then breaks for guests who keep chatting past midnight. Its system prompt template inserts today's date on every request.

The date is the cause. Claude Sonnet 5.6 has preserved thinking, so the Claude API runs a prefix check on thinking blocks sent back to it. A block's prefix is `system`, `tools`, and every earlier message. At midnight the date in `system` rolls over, which changes the prefix of all thinking already in the conversation. That thinking becomes invalid, and the next request can fail.

The fix is to make the app append-only. It builds the system prompt once when the guest's conversation starts and keeps sending that copy, old date included. When the day changes, it states the new date in a message at the end of the conversation and leaves that message there on later requests.